**Attach Bundle and Slack group direct messages**

Attach Bundle, the Claude Tag endpoint in the Claude platform's beta organization API, attaches a Bundle to a Slack channel or a Slack workspace, and it rejects group direct messages.

```
POST /v1/organizations/claude_tag/bundles/{bundle_id}/targets
```

A Slack group direct message takes no Claude Tag Bundle, and a request to attach a Bundle to one returns 400.